How much should a rejection message say? A backend engineer building a booking tool on the Model Context Protocol (MCP) has drafted "bad date" and wonders whether the assistant can do anything useful with it.

The worked example in MCP proposal SEP-1303 (created 2025-08-05, status Final) gives her a pattern. A model calls `book_flight` with `departureDate: "12/12/2024"`. The server returns a Tool Execution Error, a result flagged `isError: true` that the model can see, with the text "Dates must be in the future. Current date is 08/08/2025". That wording supplies two things: the rule that was broken and today's date. The model then sends a corrected call:

```typescript
request: {
  method: "tools/call",
  params: {
    name: "book_flight",
    arguments: {
      departureDate: "12/12/2025"  // Future date
    }
  }
}
```

The SEP is a historical record, so binding requirements come from the current MCP specification.